Usage analytics for Claude directory plugins become available once a submitted plugin is live. Anthropic lists three things that they show: installs broken down by product surface and version, how often the plugin's listing is viewed, and which searches lead to it. The analytics are described in Anthropic's changelog entry on the plugin submission portal for developers on paid Claude plans.